**Contract inventory: which agreements affect offering Enterprise Frontier Safeguards**

Before a company offers Enterprise Frontier Safeguards (EFS) to the customers it serves with Claude, it helps to list what is already signed with Anthropic. EFS keeps a customer's safety data in a bucket that the company or the customer holds. Offering it is in beta on the Claude API, Claude Platform on AWS, Amazon Bedrock (bedrock-runtime), and both the Anthropic managed and Google managed forms of Claude Models on Google Cloud.

| Item on file | Effect on EFS |
| --- | --- |
| Agreement with Anthropic, such as the Commercial Terms of Service and the Service Specific Terms | The beta is available under this agreement. |
| Approval to use EFS | Needed first. A company without it applies for EFS before going further. |
| Approval to offer EFS | A separate approval from Anthropic. Ask the Anthropic account team, or the Anthropic sales team at claude.com/contact-sales when there is no account team. |
| Business Associate Agreement (BAA) | Creates no exception to the protected health information (PHI) rule below. With a BAA, EFS is not currently available on Amazon Bedrock or on Claude Models on Google Cloud (Google managed). |
| BAA plus Legacy Zero Data Retention (ZDR) | EFS has to be used in a new organization. |

The PHI rule is this: on Claude Platform, accepting the terms opens EFS only to organizations that don't process PHI.

The last row carries a warning. A company with both a BAA and Legacy ZDR must not confirm that its current organization is free of PHI. That holds for both channels, the Verification Portal and a confirmation given through the account team.